A test engineer checks builds on many machines: a Mac, two Windows laptops, and three Linux workstations, all signed in to Claude Code. After she signs in on a seventh machine, the Mac asks her to log in again, although no administrator touched her account.

She has reached the sign-in limit in Claude for Government, where Claude Code is in early access. When the same user makes a new Claude Code sign-in while six are active, the one closest to expiring ends. The new sign-in goes ahead, and here the Mac's was nearest to its expiry.

To use the Mac again, she runs `/login` at the Claude Code prompt. If six sign-ins are still active at that moment, this one in turn ends whichever is then closest to expiring. Every sign-in also ends at the organization's Session idle timeout or Maximum session length, and after 30 days at most.